**A developer asks:** We don't run SPIRE, we use a different SPIFFE issuer. Which parts of Claude API federation carry over and which do I work out myself?

**Answer:** Only the SPIRE configuration steps are tied to SPIRE. Replace them by following your issuer's own documentation for two tasks: setting up its OIDC discovery endpoint and retrieving JWT-SVIDs (SPIFFE identities as signed JWTs). Also configure it to populate `iss` and `iat`, since Anthropic requires both and the JWT-SVID spec doesn't mandate them. After that, the remaining stages of Workload Identity Federation are the same for any implementation: configuring Anthropic, acquiring and using the token, and scoping the federation rule. The audience remains `https://api.anthropic.com`.